**A colleague brought up an FTC case involving OkCupid and AI training data. What was that about, and why is it on Anthropic's legal watch list?**

The case is *FTC v. Humor Rainbow/OkCupid*, from March 2026. The AI Governance Currency Watch, a file in the ai-governance-legal plugin of Anthropic's anthropics/claude-for-legal repository that tracks areas of AI law most likely to have moved, cites it under US federal developments. According to the file, the case treated undisclosed training-data sharing as a §5 violation, and it is the file's example for its statement that the FTC's §5 theory is expanding. That characterization reflects the file's last verification on 2026-05-10, and the file advises confirming such points against a current source.